Neither of the two roles that handle transcripts and reviews in a Claude Enterprise Frontier Safeguards (EFS) S3 bucket lets Anthropic read a transcript. One is for writing, listing and permanently deleting under `transcripts/`. The other works with review cases and can read your responses, but has no way to write, alter or delete them. They are the transcripts role and the review role, and they join ingest, read, maintenance, media-erasure and verify to form the seven IAM roles present in every setup, used or unused, so that storing something different later calls for no change.